Environment variables, a settings file and helper scripts are the three ways to configure gateway authentication in Claude Code. Claude for Excel, PowerPoint, Word and Outlook rely on other mechanisms. Credentials for an LLM gateway are typed into the add-in's interface. Google OAuth serves Vertex AI, and an Azure API key serves Microsoft Foundry. For Amazon Bedrock, for Foundry without a key, and for Entra gateways that admins manage from the Enterprise Admin Console, authentication goes through Microsoft Entra ID.